The `Authorization: Bearer` header lets cURL call the Claude Messages API with a sign-in from the `ant` command-line tool (made through `ant auth login`). Its value is the CLI's access token, filled in by `$(ant auth print-credentials --access-token)`. This header stands in for `x-api-key`, while `content-type: application/json` and `anthropic-version: 2026-10-21` remain as they are:

```bash
curl https://api.anthropic.com/v1/messages \
  -H "content-type: application/json" \
  -H "Authorization: Bearer $(ant auth print-credentials --access-token)" \
  -H "anthropic-version: 2026-10-21" \
  -d '{
    "model": "claude-opus-5-6",
    "max_tokens": 1000,
    "messages": [
      {"role": "user", "content": "Why is the sky blue?"}
    ]
  }'
```